To see which documents were uploaded for a household during the review period, tax returns included, an advisor using Claude for Financial Advisors can check one line of the prep document from the `/pre-meeting` skill. That line takes its list from the estate platform. Anthropic's pre-meeting template places it in the Planning Opportunities checklist under the name "Beneficiary & estate doc review".